# Choosing between tool search and standard tool calling on the Claude API

The tool search tool lets Claude look through a catalog of tool definitions and load only the ones that a request needs. Tools marked `defer_loading: true` stay out of the context window until a search finds them. With standard tool calling, every definition is loaded at the start.

**Choose tool search if any one of these is true:**

- The application offers 10 or more tools.
- The definitions take up more than 10k tokens.
- Claude picks the right tool less reliably as new tools are added.
- Several MCP servers are aggregated, with 200+ tools among them.
- The tool library keeps growing.

**Stay with standard tool calling if:**

- There are fewer than 10 tools.
- Each request uses every tool.
- The definitions are small, under 100 tokens in total.

Two further checks can settle the decision. The first is the API surface. Tool search is available on the Messages API (`/v1/messages`) and can be included in Message Batches API requests, but Managed Agents does not offer it. The second is catalog size: a single request can carry at most 10,000 deferred tools.

There is no separate meter to budget for. The `usage.server_tool_use` object in the response has no field for tool search. The definitions that a search brings into context are counted as input tokens, just as any other tool definition is.

As an example, a support bot with four tools that it uses on every request fits standard tool calling. An assistant with 60 tools, and more arriving each month, meets at least two of the conditions for tool search.